**List Compliance Role Permissions (Claude API)**

List Compliance Role Permissions is an endpoint of the Claude API that returns the permissions belonging to one role in an organization. It is a read request made with the HTTP method GET, and the path names both the organization and the role:

```
GET /v1/compliance/organizations/{org_uuid}/roles/{role_id}/permissions
```

The organization UUID takes the place of `{org_uuid}`, and the role ID takes the place of `{role_id}`. The permissions come back as a list in the `data` field of the response.